**How custom content documents are chunked**

A custom content document, whose `source` has `"type": "content"` and a list of content blocks, receives no additional chunking from the Claude API. In the citations feature, a chunk is the smallest unit that Claude can cite. Every text block that the developer supplies counts as exactly one chunk, so a document with two text blocks has two chunks. Plain text and PDF documents differ here, since the API divides them into sentences.